**If a big export from my Claude connector drops halfway, does Claude start over from zero?**

It doesn't have to. With the experimental MCP files extension (`io.modelcontextprotocol/files`), a tool on your remote MCP server lists a download target, the entry in the result's `_meta` that says where the file is. Claude can always fetch that file whole. When the target sets `"credentials": "omit"`, Claude can also fetch the file in parts, or pick up from where an earlier request stopped:

```json
{
  "name": "q3-orders.csv",
  "mimeType": "text/csv",
  "size": 20971520,
  "url": "https://download.example.com/d/01JD3V9P4Q?sig=...",
  "credentials": "omit"
}
```

Your storage has to cooperate by answering a `GET` that has a `Range` header with status `206`, the requested bytes, and a `Content-Range` header. Expect breaking changes to the extension.